An operations coordinator spends her day with a chat assistant in one browser tab and her project tracker, team messaging and diagramming tools in three others. She keeps copying things between them and wants to work in one place.

On January 26, 2026, Anthropic announced interactive connectors in Claude, powered by MCP Apps, an extension to the Model Context Protocol (MCP). They let her open work tools and interact with them inside a Claude conversation. She can build and update project timelines in Asana, draft, edit and send Slack messages in a formatted preview, and visualize ideas as diagrams in Figma, all without switching tabs. To set this up, she goes to claude.ai/directory and connects the apps she uses from the "featured" section.